Support lead Aisha built a Slack workflow that posts each new escalation into a channel her company shares with a hardware vendor. She put `@Claude` in the workflow's message so that every escalation would get an immediate summary. The messages arrive, and no summary follows.

Because the channel is shared with another company, it is a Slack Connect channel. Claude Tag doesn't reply to a message that another app, bot, or Slack workflow posts in such a channel, even one that mentions `@Claude` and even when Claude is turned on there.

The post isn't lost, because Claude still reads it as context. Aisha or a colleague can reply to the workflow's message with `@Claude` and a request, such as "summarize this escalation", and Claude answers that person with the workflow's message available to it.